**Reference card: models that support data residency on Claude Platform**

Data residency lets a developer manage where data is processed and stored. Its status is stable, and it consists of two settings that work independently. *Inference geo* is the per-request location of model inference, set with the `inference_geo` parameter or a workspace default. *Workspace geo* is the location of data at rest and of endpoint processing, for example code execution and image transcoding.

Eighteen model IDs are listed as supporting the feature.

| Family | Model IDs |
| --- | --- |
| Fable | `claude-fable-5-2`, `claude-fable-5-1`, `claude-fable-5` |
| Mythos | `claude-mythos-5-2`, `claude-mythos-5-1`, `claude-mythos-5`, `claude-mythos-preview` |
| Opus | `claude-opus-5-6`, `claude-opus-5-5`, `claude-opus-5`, `claude-opus-4-8`, `claude-opus-4-7`, `claude-opus-4-6` |
| Sonnet | `claude-sonnet-5-6`, `claude-sonnet-5-5`, `claude-sonnet-5`, `claude-sonnet-4-6` |
| Haiku | `claude-haiku-5-5` |

**The cutoff.** `inference_geo` works on Claude 4.6 and later models, and the 4.6 entries in the table are `claude-opus-4-6` and `claude-sonnet-4-6`. Pairing the parameter with an earlier model gets the request rejected with a 400 error, so code that sends traffic to several model generations should attach `inference_geo` only to calls aimed at Claude 4.6 or later.

**Haiku.** The only Haiku model on the list is `claude-haiku-5-5`.

**Retention.** The feature is eligible for zero data retention (ZDR). That eligibility is qualified, because restrictions apply to Covered Models, so a model's place in the table shows data residency support and does not settle its ZDR terms.